**The `claude-pr-steward-watching` label as a setup check**

Seeing `claude-pr-steward-watching` show up on a GitHub pull request after commenting `@claude steward` is the expected result of a setup test. For the test, the pull request must come from an account with write access whose author is included by the **Runs for** setting on the Claude Ship page. The feature being checked is PR Steward, which commits Claude's fixes to pull requests. When it hasn't been muted, it also posts a comment under the heading **Claude PR Steward**.